**Preparing live Zoom video for AI analysis**

Face detection, emotion analysis and similar AI work on a live Zoom meeting come after decoding, because frames from Zoom RTMS (Realtime Media Streams) are H.264-encoded and carried as base64. The Zoom plugin's example unpacks them in two lines:

```javascript
const videoFrame = Buffer.from(message.data, 'base64');
const decodedFrame = h264Decoder.decode(videoFrame);
```

The H.264 step needs ffmpeg or a similar tool. Each message also supplies `width`, `height` and `timestamp`, which accompany the decoded frame into analysis. In the plugin, part of Anthropic's knowledge-work-plugins repository, this handler is named `processVideo`.